**What everyday lookups can Claude do on my PocketSmith transactions and accounts?**

Through PocketSmith Complete Access, a connector in the Claude marketplace for the PocketSmith personal finance software, you can search, filter and categorize your transactions by describing what you want in plain language. The scope is wider than a single account: you can investigate patterns across all your accounts and check balances. You can also review how your data is organized in PocketSmith, namely your categories, labels and saved searches. PocketSmith groups these abilities under the heading "Understand your money," and they work on your live PocketSmith data.